**The Microsoft 365 card and a missing connector**

The **Microsoft 365** card on the Config page in Claude for Government controls whether a member gets the Microsoft 365 connector in Claude Desktop. Until a card with both a **Tenant ID** and a **Client ID** is in effect for that member, the connector stays off and **Microsoft 365** is missing from their app. An administrator fills in the card, and Claude Desktop is then restarted. If the entry is still absent after the restart, the administrator looks the member up to see which level's card they get.